Wordsmith implemented Claude as the core of its drafting engine after its model-agnostic evaluation framework, one not tied to any particular model, "lit up green" across the board. According to Anthropic's case study, integration with AWS Bedrock provided the infrastructure control the legal technology company needed: ephemeral data handling, jurisdiction locking and scalability across regions. With this setup, Wordsmith keeps data ephemeral and jurisdiction-locked for EU and US requirements.